**Q: I saved our package mirror's addresses for Claude Science and figured that was the whole setup. Is there more to do?**

There is. Next, open **Settings > Capabilities** and turn on **Use the internet while making files**, which appears as **Allow network egress** in some accounts. Then check the allowed sites. If they are set to **None**, add the mirror's host. On Team and Enterprise plans, an Owner handles this step in **Organization settings > Capabilities**.

If the mirror needs a login, each person adds their own after that.

The last step is to restart the Claude desktop app. Do this on each computer, not only on the one where the addresses were saved.